Dmitri manages treasury operations for an organization with well over five hundred wallets. He wants to know whether a wallet list built for rule mapping will stop partway through.

The `tres-erp-rule-suggestions` skill in the TRES Finance plugin for Claude Code plans for that case. To build `wallets.txt`, it has Claude query Tres Finance for internal accounts, which are the organization's wallets:

```graphql
query {
  internalAccount(limit: 500) {
    totalCount
    results { id parentPlatform identifier name tags }
  }
}
```

The query's limit is 500, so when `totalCount` exceeds 500 Claude is to paginate using `offset` and fetch the remainder. The file opens with a `WALLETS (N total):` header, and each wallet follows on an indented line in the form `<parentPlatform>:<identifier> (<name>) [tags: ...]`. Dmitri can compare the number in the header with the lines beneath it.